**Q: My upstream API can take ages to reply. I've heard srt closes tunnels after a few seconds, so won't TLS termination kill my slow requests?**

It won't. With `tlsTerminate`, Anthropic Sandbox Runtime (srt) lets a whole request wait for its response without limit. The short timers apply to idle tunnels, meaning tunnels past their handshake with no request on them and nothing queued for the client. Such a tunnel is closed and its slot freed 10 s after its ClientHello if no whole request head has arrived. It is also closed 6 s after a response if no request has followed, which is 1 s later than the `Keep-Alive: timeout=5` that responses carry.